Both IP allowlist operations in the Claude Admin API (beta) share the path `/v1/organizations/ip_allowlist`, and the HTTP method picks the action:

| Method | Action |
| --- | --- |
| `GET` | Returns the organization's current list |
| `POST` | Replaces the entire list with the ranges sent |

A `POST` does not append to what is stored. Every range missing from the request body is removed from the allowlist, so one incomplete request can block the organization's users and its other systems.